"Which of these need wrapping?" asks a Go developer at a furniture-configurator shop. She knows where the code lives, which folder her agent should find it in, and which token opens it, but her struct does not build because she wrapped all three values the same way.

In Claude Managed Agents, a repository mounted on a session is described by `anthropic.BetaManagedAgentsGitHubRepositoryResourceParams`. The Go SDK treats its three fields differently. `URL` is a plain string with the repository address. `AuthorizationToken` is also a plain string, and it holds the GitHub token. Only `MountPath`, the directory where the repository appears, is wrapped in `anthropic.String(...)`.

```go
repo := &anthropic.BetaManagedAgentsGitHubRepositoryResourceParams{
    URL:                "https://github.com/org/repo",
    MountPath:          anthropic.String("/workspace/repo"),
    AuthorizationToken: "ghp_your_github_token",
}
```

That pointer becomes the `OfGitHubRepository` variant of an entry in the `Resources` slice sent to `client.Beta.Sessions.New`.